**Cutting the wait in an agent that calls several tools**

If users of a Claude agent built on the Messages API spend too long waiting while tools run, look at which tool calls are independent, that is, which ones need nothing from each other. Those calls don't have to queue up and take turns. Running them in parallel is the recommended way to shorten the wait. The condition matters: the advice covers independent tool calls, not calls where one depends on another.